**`purview_sensitivity_labels` on project document uploads**

`purview_sensitivity_labels` is an optional field of the `claude_project_document_uploaded` activity in Claude's Compliance API feed (`GET /v1/compliance/activities`). It gives the Microsoft Purview sensitivity labels of the file that the document's text was extracted from, as a `Found`, `NotApplicable`, `Unreadable` or `NotChecked` answer, or null. Because the values come from unsigned text inside the file, they work as a signal to alert on and do not prove how the file is classified. They are not encrypted with the organization's customer-managed key, if it has one.